Mei writes a report that shows who asked for each bump in spending allowance at her company, and she wonders whether the asker is always a person. In the Claude API's beta Spend Limit Increase Requests resource, the `BetaSpendLimitIncreaseRequestActor` type identifies who submitted a spend limit increase request, and it has two forms:

```
BetaSpendLimitIncreaseRequestActor = BetaSpendLimitUserActor or BetaSpendLimitScopedAPIKeyActor
```

The submitter may be a user actor or a scoped API key actor, so Mei's report has to handle both cases. The actor type covers only the submitter. A different type, `BetaSpendLimitIncreaseRequestResolvedBy`, identifies who approved or denied the request.